`client.skills.versions.create()` expects the entire contents of a custom Agent Skill every time it is called from the Claude Python SDK. The version it produces is a full snapshot, not a delta on the previous one, so any file left out of `files` is absent from that version. Passing the whole directory through `files_from_dir` avoids gaps. The `name` in `SKILL.md` has to stay the same as the Skill's current name.

```python
import anthropic
from anthropic.lib import files_from_dir

client = anthropic.Anthropic()

new_version = client.skills.versions.create(
    skill_id="skill_01AbCdEfGhIjKlMnOpQrStUv",
    files=files_from_dir("financial_skill"),
)
```